**Q: My team keeps asking why we should put instructions in a CLAUDE.md file instead of hard-coding them in our Claude Agent SDK app. What do we gain?**

Three things. CLAUDE.md, the file that holds project context and instructions for Claude, persists across all sessions in a project. It is shared with the team through git, so teammates get the same guidance from the repository. And the Claude Agent SDK discovers it automatically, with no code changes needed.

One exception matters: if your app passes an empty `settingSources` array, CLAUDE.md is not loaded. When you set `settingSources` (TypeScript) or `setting_sources` (Python) explicitly, include the level where the file lives, such as `"project"`.